Hannah is a designer who writes little JavaScript, yet she wants a small band above the Claude Code prompt with a couple of buttons. She assumes she must study event names and file layouts first.

She can describe what she wants in a Claude Code session, and Claude writes the mod. A mod is a plugin of JavaScript or TypeScript event handlers that changes how Claude Code looks and behaves. The built-in mod `cc-plugin-plugin-authoring` supports this by giving Claude the `plugin-authoring` skill for writing mods; a skill is a set of instructions Claude reads. The mod is on unless Anthropic has turned installed mods off remotely.

Hannah can confirm her session has it by running `/plugin` and searching the **Built-in** tab, or the **Installed** tab before v2.1.333. Anyone who doesn't want it can disable it in `/plugin`.